**Runbook: a Claude API agent is running out of context window**

Use this procedure when a long agent loop on the Claude API is filling its window with old tool results.

1. **Do the trimming on the server.** Some models run the preserved-thinking check, which compares the conversation as the client sent it. Server-side context editing and compaction leave the sent messages alone, so neither counts as an edit. Deleting the very same content in client code does count.

2. **Expect space from context editing, and no discount.** The feature clears old tool uses or thinking, and every pass rewrites the conversation held in the prompt cache. Anthropic's measured run paid more for context editing than it got back.

3. **Make clears rare and large.** Raise the trigger until clearing happens in a few big batches instead of on each turn. Add `clear_at_least`, the minimum a clear must remove. When less than that is available, the clear is skipped, since it would not justify the cache write.

4. **Consider compaction if the session is long enough to need it.** Compaction summarizes the conversation on the server and continues from the summary. It exists in a token-threshold form and an on-demand form. On-demand is the preferred form on platforms that offer it, so check status and availability for your platform first.

5. **Count the summary in your cost figures.** The summarization call is billed like any other request. Look for it under `usage.iterations` when comparing spend before and after the change.